# Questions and answers: typed results, images and request size

These answers concern Claude for Foundation Models, the beta Swift package that brings Claude to Apple's Foundation Models framework on iOS 27, macOS 27, visionOS 27 and watchOS 27 (all in beta).

**How do I get a Swift struct back?** Apply `@Generable` to the type, describe fields with `@Guide(description:)`, and name the type in `generating:`. Structured outputs then produce a value of that type.

```swift
@Generable
struct Recipe {
  @Guide(description: "Name of the dish") var title: String
  @Guide(description: "Cooking time in minutes") var minutes: Int
}

let response = try await session.respond(to: "Suggest a quick pasta dish.", generating: Recipe.self)
print(response.content.title)
```

**Why was `LanguageModelError.unsupportedGenerationGuide` thrown?** The selected model's declared capabilities don't include structured output. The package raises this error instead of degrading without notice. Every compiled-in model constant includes the capability.

**Do I convert images to Claude's format myself?** No. Hand image content to the framework's standard session API, and the package performs the conversion. Models with image input among their capabilities declare the framework's vision capability.

**Does `.contextSizeExceeded` catch every request that is too big?** It doesn't. That `LanguageModelError` case has two triggers: a request above the API's size limit (HTTP 413), and an invalid request whose error message includes the word `context`. A prompt that's too long usually produces a different result, an API error whose type the package doesn't expose. Handle it in a general `catch` and read `localizedDescription`.